**Is it a bug that the task budget seems to start over whenever our pipeline rewrites the message list?**

It's expected behavior when `remaining` is missing. With Claude API task budgets (beta, header `task-budgets-2026-03-13`, on supported models such as `claude-opus-5-6`), the server keeps no record of the budget spent before your code compacted or rewrote the history. The optional `task_budget.remaining` field defaults to `total`, so the countdown resets to the full allowance.

Send `remaining` in `output_config.task_budget` on the next request, and the countdown continues from where it stood. This applies to compaction done by your own code. Server-side compaction during an agentic turn works differently: it does not reset the budget, and tokens the turn consumed beforehand still count.